**More entries than the scientists remember starting**

An agricultural research institute tallies conversations in the Claude Science desktop app. The totals run higher than the agronomists report, and a developer drafts a bug ticket about phantom entries.

No ticket is needed. The counts come from the Compliance API local session list, which gives Claude Enterprise organizations the sessions run on users' machines (coverage of some products is in beta). For Claude Science, that list can hold separate sessions for the app's own background work, such as naming a conversation. Newer app versions add the reviewer and delegation tracks to that work. Older versions place some of it as extra messages inside the conversation's own transcript. A conversation that continues across some app updates also shows up as two sessions. All of this is expected, so the number of `claude_science` sessions is not a count of user conversations.